How does an agent in the Claude Managed Agents beta learn what a mounted GitHub repository's skills offer? After discovery, it holds a name, a description and a sandbox path for every skill found under the repository's root `.claude/skills` directory. The full content comes into play when a task fits one of those skills: the agent then opens the skill's `SKILL.md` file and reads it, along with whatever scripts and resources the skill includes.